**Troubleshooting MCP resources in the Python SDK and MCP Inspector**

These entries cover resources, the data that a Model Context Protocol (MCP) server exposes at URIs, when the server is written with the MCP Python SDK.

**"I don't know how to try a resource before my client is written."** Use the MCP Inspector. Start the server with `uv run mcp dev mcp_server.py`, then connect to the inspector in a browser.

**"My resource `docs://documents/{doc_id}` isn't under Resources in the inspector."** Look under "Resource Templates". The "Resources" list holds only direct resources, which have static URIs such as `docs://documents`. A URI with a parameter in it, like `{doc_id}`, defines a templated resource, and the inspector lists those separately.

**"I can't find the decorator for templated resources."** The Python SDK defines both kinds with `@mcp.resource()`. The decorator takes the URI and a `mime_type`, and a templated resource differs only in having parameters in that URI.

**"How does my function get the ID out of the URI?"** The SDK parses it for you. Each parameter in the template reaches the function as a keyword argument of the same name. For the template `docs://documents/{doc_id}`, write the signature as `def fetch_doc(doc_id: str) -> str:` and use `doc_id` directly.

**"I'm unsure what shape of response my client should handle."** Click the resource in the MCP Inspector. The click runs a test, and the inspector shows exactly the response structure that the client will receive.